**Is `thinking_mode_enabled` true/false in compliance events?**

It isn't. In the Compliance API, a `thinking_mode_enabled` entry in the `updates` array of a `claude_user_settings_updated` activity records a change to the user's thinking mode setting, and its values are strings from a fixed set: `"adaptive"`, `"extended"`, `"off"` or `"unspecified"`. Both `current_value` (immediately after the change) and `previous_value` (immediately before it) are optional and may also be null.

```json
{
  "type": "thinking_mode_enabled",
  "previous_value": "off",
  "current_value": "adaptive"
}
```

Thinking mode isn't among the settings whose changes are currently recorded, but older events may list other settings, so keep a handler for it if you process history.